**`hookSpecificOutput.sessionTitle` and `keep-coding-instructions`**

`hookSpecificOutput.sessionTitle` was added to `UserPromptSubmit` hooks in Claude Code 2.1.94, and a hook uses it to set the session title. `keep-coding-instructions` is a frontmatter field; from the same version, Claude Code supports it in output styles that come from plugins. Both additions appear in the 2.1.94 changelog entry.